The Tomlinson framework, combined with subject-specific access design, is the stated research basis for one of the four teacher skills that Anthropic includes with Claude for Teachers. Those principles guide how a lesson the teacher already has is reworked into three tiers, one each for below, at and above grade level. The skill that draws on this pairing is called `k12-lesson-differentiation`.